With one afternoon free and a list of mismatches between the company's AI rules and its daily work, a deputy general counsel named Owen has to tell the serious items from the ones where the document merely says nothing.

The policy-monitor skill, in the ai-governance-legal plugin of Anthropic's claude-for-legal repository, sorts every gap found in a sweep into one of two classes. REQUIRED means the policy misrepresents current practice. ADVISABLE means the policy is silent. The skill's example of a REQUIRED update is a policy stating "we do not use AI in employment decisions" after an AI impact assessment has approved an AI-assisted hiring screening tool with human review required. For either class, Claude is told to quote the current policy, describe the gap and draft suggested language, so Owen can read the labels and review the drafts behind them.